**Q: How do I tell whether a chore is worth handing to a Claude Code cloud scheduled task?**

Look for three traits: the work is unattended, repeatable, and tied to a clear outcome. A cloud scheduled task (formerly a routine, in research preview) is a saved prompt, repositories, and connectors that run automatically, so it suits jobs with that shape.

Deploy verification is a good example. It starts without a person, recurs after each production deploy, and ends in a go or no-go message. Labeling new issues every weeknight fits too, as does applying a review checklist to each newly opened pull request, or porting merged changes to a parallel SDK and opening a matching PR.